**I've got onboarding scripts that manage org members and workspace members through the Admin API. Will they work against Claude Platform on AWS?**

The membership parts won't. Claude Platform on AWS doesn't offer all of the Admin API, and organization membership is managed with AWS IAM instead. Adding users to an individual workspace, or removing them from one, isn't available either. Access is controlled by AWS IAM policies that reference the workspace ARN, which looks like this:

```text
arn:aws:aws-external-anthropic:us-west-2:123456789012:workspace/wrkspc_01AbCdEf23GhIj
```

Rewrite those scripts to grant or deny access through IAM policies on such ARNs. The Admin API's workspace endpoints for creating, renaming and archiving workspaces are still usable.